How can you tell that a GitHub Actions JWT was accepted in a Workload Identity Federation exchange for the Claude API? Two things come back on success. One is the short-lived Anthropic credential, recognizable because it begins with `sk-ant-oat01-`, delivered as `access_token`. The other is a number measured in seconds, delivered as `expires_in`. A denied exchange returns a `401` `authentication_error` instead.